Dynamic workflow runs that were open when a self-hosted Claude Managed Agents backup was taken are resumed by the server after a restore, which means a run can perform its actions again. This concerns backups from release 0.20.0 or later. For each run that must not continue, end it with `cma-server sched`, which lists and ends runs while no server is running.